**Sometimes nothing crashes; my code simply declines to do what Claude asked, like opening a non-web URL or running JavaScript. Is that an error result too?**

Yes. For the Claude API's browser use tool (`browser_toolset_20260801`), a call your executor won't or can't carry out is reported with `is_error: true`, the same as any other failed call. A refused navigation scheme can use content such as `Error: Navigation refused. Only http and https URLs are allowed.` A member (one of the individual tools in the toolset) that is disabled or that you haven't implemented gets a result like this:

```json
{
  "type": "tool_result",
  "tool_use_id": "toolu_013h2Q55HcNwVyapSpy2s5ZG",
  "toolset_name": "browser",
  "is_error": true,
  "content": "Error: javascript_exec is not enabled in this environment."
}
```

Both cases echo `toolset_name` and omit `browser_state`.